**Worked example: a first code review with Claude's memory tool**

Example 1 (Basic Memory Usage) of the Claude Cookbook memory and context management notebook shows Claude storing information for later use. It is written in Python against the Anthropic SDK. The memory tool is client-side, meaning that your program executes the file operations, and here a `MemoryToolHandler` object does that job.

The code under review is a multi-threaded web scraper with a race condition, a bug in which threads change shared data without synchronization. Its symptom is a result count that varies from run to run.

```python
from anthropic import Anthropic
from memory_demo.demo_helpers import run_conversation_loop
from memory_tool import MemoryToolHandler

MODEL = "claude-sonnet-4-6"
client = Anthropic()
memory = MemoryToolHandler(base_path="./demo_memory")

with open("memory_demo/sample_code/web_scraper_v1.py", "r") as f:
    code_to_review = f.read()

messages = [
    {
        "role": "user",
        "content": f"I'm reviewing a multi-threaded web scraper that sometimes returns fewer results than expected. The count is inconsistent across runs. Can you find the issue?\n\n```python\n{code_to_review}\n```",
    }
]

response = run_conversation_loop(
    client=client,
    model=MODEL,
    messages=messages,
    memory_handler=memory,
    system="You are a code reviewer.",
    max_tokens=2048,
    max_turns=5,
    verbose=True,
)
```

The handler comes from `memory_tool`, while the loop helper comes from `memory_demo.demo_helpers`. Passing `memory_handler=memory` connects the two.

In the recorded Session 1 run, which began with memory already cleared, Claude Sonnet 4.6 took three turns:

1. It issued `view /memories` and found an empty directory.
2. It issued `create` and wrote `/memories/review.md`.
3. It delivered the review, which flagged `self.results.append(result)` as a race condition.

Both memory operations came before the review text in that run.